# Troubleshooting: finding the MCP Security Interest Group's meetings and outcomes

These entries cover common points of confusion about the Security Interest Group, the Model Context Protocol (MCP) community group that vets security topics and routes them to their owners.

**Symptom: you cannot find the biweekly office hours.**
They were discontinued. On 2026-08-26 the group was restructured as a routing group, and a monthly agenda-driven call plus a digest took the place of office hours. The change was tied to a core maintainer meeting and to discussion #3316 in the `modelcontextprotocol/modelcontextprotocol` GitHub repository. Plan around the monthly call.

**Symptom: you have a topic but no idea how it reaches the call.**
The agenda is assembled on the MCP Contributors Discord. Ahead of each month's call, the facilitators publish a call for agenda in the `#security-ig` channel. Add your item there, which anyone is allowed to do.

**Symptom: you missed a call and are searching Discord for the notes.**
The posting place for notes is GitHub. Open the Discussions area of `modelcontextprotocol/modelcontextprotocol` and choose the category named "Meeting Notes - Security IG":

```
https://github.com/modelcontextprotocol/modelcontextprotocol/discussions/categories/meeting-notes-security-ig
```

**Symptom: you want an overview of the month and not a meeting record.**
Read the digest. The group produces it every month, and it summarizes which items were routed, which topics are still open, and advisories.

**Symptom: you asked about OAuth flows and were pointed elsewhere.**
Authorization protocol mechanics are outside this group's scope. They belong to the Authorization Interest Group and the Working Groups that it has spawned.